Archive Tunnel Certificate is an endpoint in the Claude API's beta organization Tunnel Certificates group, which is documented under MCP tunnels. The endpoint is deprecated. It uses POST, and its path adds `/archive` after the tunnel placeholder `{tunnel_id}` and the certificate placeholder `{certificate_id}`:

```
POST /v1/organizations/tunnels/{tunnel_id}/certificates/{certificate_id}/archive
```